**`product` values on Get Artifact Activity**

On the Claude API endpoint `GET /v1/organizations/analytics/artifacts`, the `product` dimension takes four values: `chat`, `claude_code`, `cowork` and `chat_cowork_unified`. The last one stands for Chat and Cowork unified. The list is limited to these four because they are the surfaces that create artifacts. As a filter value, written `filter[]=product:chat_cowork_unified`, `chat_cowork_unified` is accepted only where Chat and Cowork unified is available.